**Why an unvetted MCP server's output is escaped, sandboxed or bounded**

Testing an MCP (Model Context Protocol) server often means connecting to code you have never reviewed, and a testing tool cannot assume that such a server is honest. A malicious one might send terminal escape sequences, an endless response stream or an app that tries to leave its frame. Treating every byte from the server as untrusted, and escaping, sandboxing or limiting it, is the design rule of version 2 of the MCP Inspector, which exists to connect to exactly these servers.